Students in an online tutoring app should see the tutor's presented worksheet appear when presenting begins and vanish when it stops. The programmer behind the app wants to know where that switch belongs. In the Windows Custom UI example from the Zoom plugin (anthropics/knowledge-work-plugins), written for the Zoom Meeting SDK, it lives in the listener attached to the share render, the `ICustomizedShareRender` object that displays a shared screen. The callback is `onSharingSourceNotification`:

```cpp
void onSharingSourceNotification(unsigned int nShareSourceID) {
    if (nShareSourceID > 0) {
        pShareRender->SetShareSourceID(nShareSourceID);
        pShareRender->SetViewMode(CSM_FULLFILL);
        pShareRender->Show();
    } else {
        pShareRender->Hide();
    }
}
```

An `nShareSourceID` greater than zero leads to three calls: the ID is passed to `SetShareSourceID`, the view mode becomes `CSM_FULLFILL`, and the render is shown. For any other value, the example calls `Hide()`.